**Q: My data isn't bell-shaped, so I believe IQR beats z-scores for spotting outliers under the Data Analyst plugin's statistical-analysis skill. Correct?**

Correct. Anthropic's statistical-analysis skill gives three outlier-detection methods, and it describes the interquartile range (IQR) method as robust to non-normal distributions. That method flags values below Q1 - 1.5 * IQR or above Q3 + 1.5 * IQR:

```python
Q1 = df['value'].quantile(0.25)
Q3 = df['value'].quantile(0.75)
IQR = Q3 - Q1
lower_bound = Q1 - 1.5 * IQR
upper_bound = Q3 + 1.5 * IQR
outliers = df[(df['value'] < lower_bound) | (df['value'] > upper_bound)]
```

The z-score method is for normally distributed data and flags values more than 3 standard deviations from the mean. The percentile method is the simplest of the three, flagging values below the 0.01 quantile or above the 0.99 quantile.